**Does it matter where `attachments` goes in a claude-api skill eval? My cases read an invoice PDF and Claude writes an HTML summary.**

It matters, because the claude-api skill's eval format has one location for each direction. The invoice is an input artifact, so it belongs in an `attachments` array on the case's row in `results.jsonl`. The summary is an output artifact, so it belongs in an `attachments` array on the trace turn that produced it, inside `traces/<id>_rep<k>.json`.

On the results row:

```json
"attachments": [{"kind":"pdf","ref":"baseline/inputs/invoice_7.pdf","alt":"invoice"}]
```

On the trace turn:

```json
{"role":"assistant","content":"...","attachments":[{"kind":"html","ref":"baseline/out/invoice_7.html"}]}
```

Both `ref` paths are relative to the flow root, the `.claude/hillclimb/<flow>/` directory that holds the eval's results.